Priya, a postdoc in an immunology lab, has merged blood-cell data from two sequencing technologies and wants a quick look at whether the merge worked before she runs any statistics. The sysVI batch-correction reference in the scvi-tools skill, part of the bio-research plugin in anthropics/knowledge-work-plugins, assesses this visually with three UMAP panels side by side. The first is colored by `system`, the label for each technology. The second is colored by `cell_type`, and the third by expression of a marker gene, `CD3D` in its example. Together they put technology, cell labels and a gene's expression on the same embedding.

```python
import matplotlib.pyplot as plt

fig, axes = plt.subplots(1, 3, figsize=(15, 4))
sc.pl.umap(adata, color="system", ax=axes[0], show=False, title="By System")
sc.pl.umap(adata, color="cell_type", ax=axes[1], show=False, title="By Cell Type")
sc.pl.umap(adata, color="CD3D", ax=axes[2], show=False, title="CD3D Expression")
plt.tight_layout()
```

Here `sc` is scanpy, imported as `import scanpy as sc`.